**I made `data/tls.crt` and `data/tls.key` with OpenSSL. How do I tell the tunnel's proxy to use them?**

Point to them from the `tls` block of `config/mcp-proxy.yaml`. In the Docker Compose quickstart for MCP tunnels on Claude Platform (research preview), that file configures the proxy, the container that terminates the tunnel's inner TLS:

```yaml
listen_addr: ":8080"
tunnel_domain: abcd1234.tunnel.anthropic.com
tls:
  cert_file: /data/tls.crt
  key_file: /data/tls.key
routes:
  echo: http://hello-mcp:9000
```

The two paths begin with `/data` because your local `./data` folder is mounted there inside the container. The file has three other top-level keys. `listen_addr` puts the proxy on port 8080, `tunnel_domain` takes the **Domain** value shown for your tunnel in the Claude Console (the one above is a placeholder), and `routes` is the map of MCP servers behind the tunnel.